**Run commands for Claude Agent SDK scripts**

`npx tsx agent.ts` runs a TypeScript Claude Agent SDK script. In an existing project that uses CommonJS, the script is named `agent.mts` and the command becomes `npx tsx agent.mts`. `uv run agent.py` runs a Python script in a uv project. `python agent.py` runs it after a pip install, with the virtual environment still activated.

```bash
npx tsx agent.ts    # TypeScript
npx tsx agent.mts   # TypeScript, CommonJS project
uv run agent.py     # Python with uv
python agent.py     # Python with pip, virtual environment activated
```